**Q: After updating Claude Desktop, some tool records reach our collector with no text, even though content capture is on. What's being dropped?**

In Claude Desktop 20.24353.0 or later on third-party (3P), two kinds of tool content can be missing from the OpenTelemetry export. First, when Claude saves to a project's memory from that project's chat, the call arrives at your collector without its text. Second, if you don't capture model responses, the results of Claude's tools that read other chats and sessions also arrive without text.

Don't read these gaps as meaning the text never reaches your collector, because the same text can still arrive in other events.